**Q: After a Claude Code update, our OpenTelemetry `user_prompt` events have a `prompt_text` field that looks identical to `prompt`. Is that a duplication bug?**

It is intentional. Claude Code 2.1.287 (October 1, 2026) added `prompt_text` to the OpenTelemetry `user_prompt` event as a copy of `prompt`. The copy exists for telemetry backends that nest dotted keys.

Because the two fields hold the same content, they need the same handling. Wherever you drop `prompt`, drop `prompt_text` as well, and wherever you mask `prompt`, mask `prompt_text` too. A rule that names only `prompt` leaves the copy in `prompt_text` untouched.